`review-pr-ci` in anthropics/claude-cookbooks supplies a Markdown template for the review body. It starts with a "PR Review" heading, a Recommendation and a Summary of 1-2 sentences:

```markdown
## PR Review

**Recommendation**: APPROVE | REQUEST_CHANGES | COMMENT

### Summary
[1-2 sentence overview of what this PR does]
```

Two collapsible `<details>` blocks come next. The first is titled "Actionable Feedback (N items)" and the second "Detailed Review".